**My Claude Code model switch ended with `API error:`, a status code, and `model not changed`. Should I retry, or is the model name wrong?**

Read the server's explanation that follows the HTTP status and act on what it says. This message means the API refused the minimal request that Claude Code sends to verify a picked model, and your session stayed on its current one. For a rate limit or a 5xx status, wait and then pick the model again.

Some refusals have separate wording and don't use this format. A name that Claude Code can't confirm exists produces "Model not found", and "Model is restricted by your organization's settings" is likewise its own error.